Thinking blocks written by Claude Opus 5.5, Claude Sonnet 5.5, or Claude Sonnet 5.6 still count after a conversation moves to Claude Opus 5.6, so editing `system`, `tools`, or messages ahead of them can fail the prefix check. The situation differs when the starting model is Claude Sonnet 5 or Claude Opus 5, 4.8, 4.7, 4.6, 4.5, or 4.1. Edits to those conversations carry that risk only once the history holds blocks from Claude Opus 5.6 or another model with preserved thinking.